**Does automatic MCP sign-in need anything different on Windows PCs running Claude Desktop on 3P?**

Yes, and it depends on your identity provider. The feature is `oauth.autoConnect` in a remote `managedMcpServers` entry, which signs people in without a Connect press when the provider can do it with no prompt. On Windows with Entra ID, set `oauth.authFlow` to `broker` so that sign-in goes through the OS identity broker. Any other provider must accept the Windows sign-in.

```json
{
  "oauth": {
    "tenantId": "<tenant-id>",
    "clientId": "<client-id>",
    "scope": "api://<app-id>/<scope>",
    "authFlow": "broker",
    "autoConnect": true
  }
}
```

The broker works only with commercial and GCC tenants. It also needs an Entra-registered device and the broker redirect URIs in the app registration.